**Removing the keyless option from Claude Code on managed machines**

To take the sign-in without an API key off Claude Code's login screen across managed machines, start with Claude Console roles. A developer whose role cannot create API keys will be unable to sign in to Console at `/login` once the change lands, so grant a suitable role to everyone first. Then use device management tooling to push a managed settings entry to each machine. The entry is `forceLoginOrgUUID`, and its value is the organization ID of your Console organization.